Why does a retry on a different Claude model cost more than the cached request it replaces? Prompt caches belong to individual models, so the new model must write the conversation afresh, at a higher price than reading it. The Messages API beta `fallback-credit-2026-07-01` narrows the gap by charging the read price for the part that the refusing model had read from cache. Ordinary billing covers the refusal itself and the rest of the retry. This adjustment is fallback credit.